**I'm using the Zoom plugin for Claude to plan a partner integration. Do the Zoom Commerce quote and subscription endpoints have non-admin scopes, or only admin ones?**

Only admin ones are listed. The Zoom plugin's oauth skill keeps a granular OAuth scopes reference at `partner-built/zoom-plugin/skills/oauth/references/granular-scopes.md` in the anthropics/knowledge-work-plugins repository, which maps each Zoom API endpoint to its scopes. For the Zoom Commerce Platform, Product Catalog, Quote and Subscription endpoints, every scope in it ends in `:admin` and follows one pattern:

```
zoom_commerce:<read|write>:<resource>:admin
```

Examples include `zoom_commerce:read:file:admin`, `zoom_commerce:read:product_catalog:admin`, `zoom_commerce:write:quote:admin` and `zoom_commerce:read:subscription:admin`. None of those four groups shows a version without the `:admin` suffix.